`/ai-governance-legal:aia-generation [use case]` runs an AI impact assessment (AIA) in the team's house style. The command belongs to the `ai-governance-legal` plugin in Anthropic's claude-for-legal repository.

```
/ai-governance-legal:aia-generation "AI-powered resume screening for HR"
```

It moves through four stages in order: intake questions, the impact assessment in house format, a policy consistency check, and mitigation conditions.